**Can we postpone the API upgrade until we've finished tuning `top_p`?**

*My lead's plan: move to a Claude 4.7 or later model now, hold the Claude API version below `2026-10-21`, and keep our hand-tuned `top_p` for another quarter. Sound reasonable?*

The plan fails as soon as you change models. Version `2026-10-21` removed `temperature`, `top_p` and `top_k`, but the versions before it already return a 400 error for a non-default value of any of the three on Claude 4.7 and later models and on Claude Mythos Preview. A hand-tuned `top_p` is exactly such a value, so holding the API version back doesn't preserve it on those models.

Put the quarter's tuning effort into prompts. Anthropic's recommendation is to omit these parameters and guide model behavior with prompting.